`.mcp.json`, the project file for MCP servers in Claude Code, caused two serious failures before v2.1.257 when it wasn't a regular file. A FIFO (named pipe) at that path left a command that reads the file, such as `claude mcp add --scope project` or `claude mcp remove`, waiting forever with no output. A symlink to a device file such as `/dev/zero` made memory grow until the process was killed. Since v2.1.257, these commands exit with "Can't read .mcp.json" instead.